**`client.messages.parse` for entity profiles (Python SDK)**

`client.messages.parse` is the Anthropic Python SDK call that the Claude Cookbook guide "Knowledge graph construction with Claude" uses for structured outputs during entity summarization. The request sends the filled-in `SUMMARIZE_PROMPT` template (entity name, type, excerpts and relations) as a user message, sets `max_tokens=4096`, and passes `EntityProfile`, a Pydantic model with `summary`, `key_facts` and `time_range` fields, as `output_format`. The model is `claude-sonnet-5-5`, held in `SYNTHESIS_MODEL`. The typed profile comes back in `response.parsed_output`.

```python
SYNTHESIS_MODEL = "claude-sonnet-5-5"

response = client.messages.parse(
    model=SYNTHESIS_MODEL,
    max_tokens=4096,
    messages=[
        {
            "role": "user",
            "content": SUMMARIZE_PROMPT.format(
                name=name, etype=G.nodes[name]["type"], excerpts=excerpts, relations=relations
            ),
        }
    ],
    output_format=EntityProfile,
)
return response.parsed_output
```